**Briefing: monitoring client onboarding with the Valuecase App**

*What it is.* The Valuecase App appears on the Claude marketplace. Tracking client onboarding progress and updating action plans are two of its listed uses. The others are building customer onboarding portals and digital sales rooms.

*What the listing claims.* According to the Valuecase App listing, Claude receives full context on the user's spaces, meaning the digital sales rooms and onboarding spaces in that user's Valuecase workspace. The listing says that this lets the user review engagement, check progress, and keep customer-facing workflows moving from one place.

*Tools for activity and people.* Five tools relate to what is happening in a space and who is involved. Action plans are covered by `list_space_action_plans` and form submissions by `list_space_form_submissions`. Comments have two tools, `list_space_comments` and `create_space_comment`. Owners are covered by `list_space_owners`.

*Tools for structure and detail.* Six further tools retrieve how a space is put together. Two of them carry "space" in the name, `get_space_summary` and `get_space_content_tree`. Two concern blocks, `get_block` and `get_block_types`. The remaining pair is `get_content_outline` and `get_visibility_options`.

*How the groups relate to a progress check.* A team lead who asks Claude where a client's onboarding stands is raising the kind of question that the listing describes as checking progress. Going by their names, the summary, action plan, form submission and comment tools are the ones closest to that question.